**Writing MCP tools beside MCP results or repository files**

MCP tools that write need extra care in Claude Managed Agents (beta) when the same agent reads MCP results or repository files, since people outside your team can author both. Enable only the tools the agent needs. Then apply `always_ask`, the permission policy that holds each call for approval, to a writing tool in either of two cases: you cannot undo its changes, or text in a tool result should not be enough to make it run.